**Anthropic's 2026 Agentic Coding Trends Report**

On January 21, 2026, Anthropic published an article titled "Eight trends defining how software gets built in 2026." It introduced the company's 2026 Agentic Coding Trends Report, which identified eight trends that Anthropic predicted would define agentic coding during that year. Agentic coding refers to software development in which AI agents write code while engineers coordinate them.

The report sorts its eight predictions into three categories. Foundation trends change how development happens. Capability trends expand what agents accomplish. Impact trends affect business outcomes.

Anthropic grounded the forecast in what it said happened the year before. In 2025, according to the article, engineering teams discovered that AI could handle entire implementation workflows, and it gave three examples: writing tests, debugging failures and navigating complex codebases. Anthropic predicted that these capabilities would expand significantly in 2026.

The article placed this development in historical terms, describing the software development lifecycle as undergoing one of its most significant changes since the graphical user interface. It located the change in the engineer's role. Engineers, Anthropic wrote, are shifting from writing code to coordinating agents that write code, and they are focusing their own expertise on architecture, system design and strategic decisions.